The project knowledge search tool is what Claude uses when retrieval augmented generation (RAG) is enabled for a project. Claude searches the uploaded documents with it and retrieves only the most relevant information needed to answer the question at hand. The whole body of project content is not loaded into memory at once. RAG for projects, and this way of working, is available on the Pro, Max, Ultra, Team, and Enterprise plans.